**Puzzled by something in Claude Managed Agents. My "citation formatter" agent sits in `subagents.predefined_agents`, yet none of my workflow runs ever touch it. What did I miss?**

That list is the roster, and a workflow run doesn't use the roster. The roster serves direct delegation from your agent. A run, which is the server's background execution of a workflow the agent wrote, can use the agents named under `workflows` and, while `workflows.inline_agents` is enabled (the default), agents it defines itself. Add the formatter to the workflow list in your `multiagent_20261001` block:

```python
"workflows": {"type": "enabled", "predefined_agents": [...]}
```

Entries take the same forms as roster entries, up to 20 of them. If you want the formatter reachable both by direct delegation and from runs, put it in both lists. This applies to the Managed Agents beta outside Amazon Bedrock.